A developer who wants to see a Claude Managed Agents deployment described entirely in files can study a weekday briefing agent. Files define its agent, environment, vault, cron deployment and pair of memory stores, and `ant apply` applies them. Once scheduled, the agent goes through Slack channels and GitHub pull requests every weekday and sends a single short brief to Slack. Anthropic publishes this project in the claude-quickstarts repository as Managed Agents: Daily Brief.